The Virtual Claude Workshop is a product experience from Anthropic that runs for 1.5 hours and is presented with Tenex. It is not tied to a single date. Several sessions are scheduled, and each person who signs up selects the date and time they prefer on the form.